**Q: Why did Crunched pick Claude over other language models?**

Crunched, an AI Excel analyst for finance and consulting power users, evaluated multiple LLMs (large language models) before deciding. According to Anthropic's case study on the company, it chose Claude for a combination of three things: speed, accuracy on quantitative tasks, and reliable performance on complex, multi-step financial modeling workflows. Those criteria followed from what the product had to do. Crunched needed an AI foundation that could handle workbooks with 50+ tabs and thousands of formulas while staying accurate on finance-specific calculations such as DCF (discounted cash flow) and LBO (leveraged buyout) modeling.